**Pull request description: store Claude conversations exactly as sent (Python)**

*Problem.* Our Python service calls Claude Fable 5.1, a model with preserved thinking. The API compares `system`, `tools` and `messages` with what each replayed `thinking` block recorded, so any code touching those parts between two requests of a conversation is in scope. Our resume path rebuilds all three:

```python
def resume(record):
    return {
        "system": render_current_prompt(),
        "tools": connected_tools(),
        "messages": [to_api(m) for m in record.app_messages],
    }
```

A deploy can change the prompt, a new MCP connection can change the tool list, and the round trip through our own message type can lose data.

*Change.* Resume now reloads the stored request parts, and new turns are appended after them:

```python
def resume(record):
    return {
        "system": record.sent_system,
        "tools": record.sent_tools,
        "messages": list(record.sent_messages),
    }
```

*Paths still to audit.* This covers persistence, resume, restart and deploy. Remaining are the request builder, compaction and truncation, reminder and context injection, media handling, plugin or MCP connections made during a live session, sub-agent transcripts, and model switching.

*Does it need the eval?* No. The patch removes edits and affects only how the history travels, and a fix of that kind is safe to propose even in a project with no eval. Three kinds of follow-up would need one: replacing the compaction scheme, dropping thinking at a boundary on purpose, and altering what Claude is told or trusts, for instance by cutting reminders or taking a file out of `system`. Safety fixes are never held back for the eval.